Contentsquare, the experience analytics platform with a plugin in the Claude marketplace, is described in that listing as capturing every user action automatically. The listing adds that Contentsquare analyzes those actions retroactively and that no tagging is needed. These are claims made on the claude.com marketplace page for the Contentsquare plugin.